**Registering an MCP server's URL at the authorization server**

The URL registered for a Model Context Protocol (MCP) server has to match what clients send character for character. If clients send `http://localhost:3000/mcp`, the registration needs the `/mcp` path as well, and a trailing slash has to be there whenever clients include one. A registration that differs can lead the authorization server to reject the client's `resource` value. The error shown in that situation might be `invalid_target`.